**I keep seeing `thinking_mismatch_allowed` in Claude API responses. Is that the cost of enforcement showing up?**

No. That entry appears when a request carries only the `thinking-binding-controls-2026-08-01` beta header, sets no `prefix_mismatch_behavior`, and gets no error. The API records that a replayed thinking block failed the prefix check (the conversation before it had changed), and it drops nothing. This makes a header-only run useful for locating history edits in production traffic. It says nothing about what enforcement would cost, because nothing was enforced. To measure that, set the behavior explicitly, as in this request fragment:

```json
"thinking": {
  "block_binding": {"prefix_mismatch_behavior": "drop_block"}
}
```

The other value is `"error"`.